A briefing doc ready on Monday morning, with a follow-up email drafted but not sent, is Anthropic's illustration of a task scheduled for 6 am in which Claude reads through email threads, transcripts and recent news. No device has to be online for such a scheduled task, and closing the laptop does not stop work in progress. Both behaviors came with the July 7, 2026 update to Claude Cowork.